Counter staff at a plumbing-supply wholesaler ask a Claude assistant which fittings match which pipes. The developer is recording the first two versions for an eval report and is unsure how much must be filled in for each one.

Very little. In the hillclimb report's `state.json` (schema `hillclimb/v2`), each version under test is a `Variant`, and only `id` is required: `{ "id": "baseline" }` and `{ "id": "v1" }` are both complete. Optional `label` and `description` strings add context, and `target` records what was changed, using one of `"system_prompt"`, `"skill"`, `"tools"` or `"code"`.

```json
"variants": [
  { "id": "baseline" },
  {
    "id": "v1",
    "label": "Thread lookup",
    "description": "Added a thread-size lookup tool",
    "target": "tools"
  }
]
```

The renderer displays the fields that are present and hides the ones that are absent.